Hana wrote a Claude Code script that waves through calls to the ticket-tracker MCP server she uses daily. It decides by checking whether the tool's name starts with `mcp__tracker__`. A colleague reviewing it asks whether a name is the right thing to trust.

It isn't. Her script is a `PreToolUse` hook, which runs before Claude Code processes a tool call, and for MCP tools its input includes an `mcp_server` object (Claude Code v2.1.274 or later). Trust decisions should rest on `mcp_server.source`, which says where the server's definition came from, rather than on `mcp_server.name` or the `mcp__<server>__` tool-name prefix.

```bash
SOURCE=$(jq -r '.mcp_server.source')
```

She can then compare `SOURCE` with values such as `plugin`, `sdk`, `user`, or `project`. `McpServerProvenance` in the Agent SDK reference lists every value and says how to treat one she doesn't recognize.